The founder of a travel-itinerary planner has stayed on Claude Sonnet 4.6 because he assumes a newer model would cost more and might not hold his long destination guides.

Claude Sonnet 5.6, the current Sonnet model on Claude Platform, is cheaper. It costs $2 per million input tokens and $10 per million output tokens, against $3 and $15 for Claude Sonnet 4.6. Capacity is the same: both have a 1M-token context window and a 128K-token maximum output on the synchronous Messages API, measured in tokens.

The reliable knowledge cutoff, the date through which a model's knowledge is most extensive and reliable, is October 2026 for Claude Sonnet 5.6 and August 2025 for Claude Sonnet 4.6. One behavior to test is adaptive thinking, where the model decides how much to think. It is always on in Claude Sonnet 5.6.